**Q: All our Claude Enterprise seats are taken and I need to invite someone. Must I go buy a seat in settings first and then come back?**

A separate trip isn't required. Claude Enterprise lets you purchase a seat as part of adding a new member: if no seat is available when you invite someone, you're prompted to buy one.

Purchasing seats is limited to Owners, Primary Owners, and members with a custom role whose Billing permission is "Can manage." As with any seat added during the annual term, the new one is prorated for the remainder of the billing cycle and charged immediately. Owners and Primary Owners can also buy seats ahead of time in Organization settings > Organization and access.